An instructional coach is planning a staff discussion on AI, and past attempts have dissolved into vague unease that nobody could put into words. The ethics lesson of the Claude Academy course AI Fluency for K-12 Educators supplies a starting list of six ethical tensions: dependency, de-socialization, bias, student agency, equity of access and environmental impact. Educators are not asked to tackle all six. Each one thinks about their role and the students they serve, chooses one or two concerns that feel most important or most unresolved right now, and jots a quick note on why it matters in their context. The list is open, so a teacher may pick something else entirely. The coach can have every participant make that choice and write the note.